**`sshHostAllowlist` lookup order in Claude Desktop**

`sshHostAllowlist` lists the hosts allowed for SSH remote sessions, and Claude Desktop searches three places for it in turn:

1. Configuration that an administrator delivers through machine-scoped device management (`HKLM` policy on Windows, a macOS configuration profile, `/etc/claude-desktop` on Linux), the Enterprise Admin Console, or a trusted bootstrap server (a `bootstrapUrl` set through device management or covered by `trustBootstrapDelivery`).
2. Claude Code's managed settings on the device.
3. Configuration that the user applied locally in the in-app configuration window; user-scope `HKCU` registry policy counts here.

With no list found anywhere, SSH remote sessions are off.